**`OTEL_LOG_TOOL_DETAILS=0` versus unset in Claude Code**

`OTEL_LOG_TOOL_DETAILS` is the Claude Code telemetry variable for logging tool parameters, and `0` has an effect that leaving it unset does not. While the variable is unset, names of third-party plugins and skills can appear in the `plugin.name` and `skill.name` attributes of the OpenTelemetry output. An explicit `0` hides those names.

```bash
export OTEL_LOG_TOOL_DETAILS=0
```